A new business development rep notices that Claude knows about people his company has never spoken to, and asks a colleague where all these contact details come from. The README of the Common Room plugin describes two origins.

The first is the set of tools that the workspace connects to Common Room: CRM, product, community and website. Common Room processes data from those connected tools on the company's behalf, under its agreement with that company.

The second is Common Room's own enrichment and Prospector data. The README gives the basis for this data as Common Room's legitimate interests in providing business contact data, whether it comes from licensed vendor datasets or publicly available sources. It adds that Common Room aggregates data from multiple third-party vendors and points readers to the Privacy Notice at https://www.commonroom.io/privacy-policy/.